Line comments in the diff view of Claude Code in the Claude Desktop app let you give Claude feedback on specific lines of its changes. Hover over a line, click the **+** that appears beside the line number, type your feedback in the comment box, and press **Enter** to add it. When you have commented on several lines, submit everything at once with **Cmd+Enter** on macOS or **Ctrl+Enter** on Windows. Claude reads the comments, makes the requested changes, and presents them as a new diff to review.